When the Claude model ID you need has no constant in the Swift package, build the identifier yourself and declare the capabilities, meaning what the model accepts:

```swift
let model = ClaudeModel(
  id: "claude-experimental-x",
  capabilities: .init(samplingParams: false, effortLevels: [.low, .high])
)
ClaudeLanguageModel(name: model, auth: auth) // auth holds the credential
```

If the ID is compiled in, a constant such as `.opus5_5` goes in `name:` instead. Either way, the beta package Claude for Foundation Models represents the identifier as a `ClaudeModel` value.